A tech lead whose agent often edits its own conversation history wants to estimate how much earlier thinking would be lost if mismatched history were treated strictly. He plans to count the warnings in his logs and report that number as exact.

Those warnings are `thinking_mismatch_allowed` entries in the `input_transformations` array of the beta Messages API (`POST /v1/messages`), which requires `anthropic-beta: thinking-binding-controls-2026-08-01`. Each marks a block that failed the prefix check, which compares the conversation before the block with the one it was created in, but was still shown to the model. Were the check enforced for the request, the block would have been removed or the request rejected (`thinking.block_binding.prefix_mismatch_behavior`). His count is only a lower bound on what enforcement would remove. Here each block is checked on its own, whereas a removal also takes the rest of that turn's consecutive thinking blocks.